The `tools` array is an optional field of `agents.create()` in Claude Managed Agents, capped at 256 entries. It covers three kinds of tool: pre-built Claude Agent tools (`agent_toolset_20260401`), MCP tools (`mcp_toolset`) and custom client-side tools. This TypeScript SDK call adds the pre-built set:

```ts
const agent = await client.beta.agents.create({
  name: "Coding Assistant",
  model: "claude-opus-5-6",
  tools: [
    {
      type: "agent_toolset_20260401",
      default_config: { permission_policy: { type: "auto" } },
    },
  ],
});
```